**My PocketSmith account is honestly a mess, with loads of uncategorized transactions. Can Claude help clean it up, or does it only answer questions?**

It can help with the cleanup. PocketSmith Complete Access, a connector in the Claude marketplace that gives Claude full access to your PocketSmith data, handles upkeep as well as analysis. Under the heading "Keep things tidy," PocketSmith names four jobs: categorizing your transactions, creating new category rules, managing files and syncing bank feeds. You describe the work in plain language. Categorizing and creating rules change your data, so Complete Access is the version suited to them. PocketSmith's separate read-only version is for users who never want Claude to modify anything.